One consultancy maintains self-hosted Claude Managed Agents for two clients, a ferry operator on Kubernetes and a florist on Docker Compose. Its developer needs the exact statements that put a loaded backup in place of the live database on each.

Both setups rename the two databases over a connection to the `postgres` database, current one first. On Kubernetes, a database administrator runs this once the dispatcher, sandbox pods, and servers are stopped:

```sql
ALTER DATABASE <database> RENAME TO <database>_upgraded;
ALTER DATABASE <database>_restored RENAME TO <database>;
```

On Docker Compose, with only the database running, one command in the old Compose directory does the same:

```bash
docker compose exec -T postgres sh -c 'psql -U "$POSTGRES_USER" -d postgres \
    -c "ALTER DATABASE $POSTGRES_DB RENAME TO ${POSTGRES_DB}_upgraded" \
    -c "ALTER DATABASE ${POSTGRES_DB}_restored RENAME TO $POSTGRES_DB"'
```

The container supplies `$POSTGRES_USER` and `$POSTGRES_DB`. Since the restored database inherits the current name, connection settings keep working.